`Claude PR Steward: I've used up this repository's limit for a bot's pull request, so I've stopped.` is a comment that Claude Code's PR Steward posts on a GitHub pull request opened by another service's bot. You have two options at that point. You can finish the work yourself, or you can comment `@claude steward`, which starts PR Steward again with the full limit available.